**Q: What does the container itself need before Claude Desktop can run an SSH session in it through a `ProxyCommand`?**

There are three requirements:

* The container has the OpenSSH server.
* It has a host key that persists across image rebuilds.
* `ssh` logs in as the container user without prompting you.

As an example, this `~/.ssh/config` entry reaches the Docker container `devbox` on `build.example.com`, so the user who must log in with no prompt is `dev`:

```text
Host devbox-container
  User dev
  ProxyCommand ssh build.example.com docker exec -i devbox /usr/sbin/sshd -i
```

Verify the setup by running `ssh devbox-container` in a terminal on your computer. Once it opens a shell in the container with no prompt, put `devbox-container` in the **SSH host** field in Claude Desktop.